Superhuman Mail is a plugin in the Claude marketplace, found at claude.com/marketplace/plugins/superhuman-mail. Its listing describes it as "The best email & calendar assistant for Gmail & Outlook." That phrase is the listing's own description of the product. The page offers an "Add to Claude" link and presents the plugin as a way to work with email and calendars from Claude.